**Listener creation instructions in the email-agent demo's system prompt**

The email-agent demo in the anthropics/claude-agent-sdk-demos repository, built on the Claude Agent SDK, adds a block of text to the agent's system prompt that teaches it to create event listeners. A listener is a script that watches for an event such as an incoming email and runs custom logic. The added text gives three steps: use the Write tool to create a TypeScript file in `agent/custom_scripts/listeners/`, export a `config` object and a `handler` function from it, and let the listener activate automatically.